Victor manages IT for a software company where every Mac and Windows laptop is already enrolled in mobile device management (MDM). He has been configuring Claude Code through the claude.ai console because it was quick, but he now wants rules that employees can't easily undo.

The console route is server-managed settings, offered on Claude for Teams and Claude for Enterprise and enforced by the client. For firmer guarantees on MDM-enrolled devices, Victor should use endpoint-managed settings. These are deployed straight to each device through macOS managed preferences, Windows registry policies, or managed settings files, and they are stronger because the operating system can protect the settings file from user modification.

Endpoint-managed settings don't reach cloud sessions in Anthropic-hosted environments. If Victor's developers run those sessions, he should keep server-managed settings configured as well.